**`sessions.create` wants an `environment_id`. How do I get one, and is it disposable?**

You get it by creating an environment, and you keep it. In Claude Managed Agents (beta), this Python call creates a cloud environment with limited networking and package managers allowed:

```python
from anthropic import Anthropic

client = Anthropic()

environment = client.beta.environments.create(
    name="weather-env",
    config={
        "type": "cloud",
        "networking": {"type": "limited", "allow_package_managers": True},
    },
)
```

Pass `environment.id` as `environment_id` to `client.beta.sessions.create(...)`. The environment is created once and reused across sessions, and the same holds for the agent that you make with `client.beta.agents.create(...)`. If your service answers many separate weather questions, each new session can point at the same agent and the same environment.